A finance analyst at a software consultancy is comparing two model generations for a coding assistant that works through long, multi-step jobs. She has seen a savings figure for ordinary usage and wonders whether long jobs save more or less.

Anthropic's November 13, 2026 guide "Building always-on agents" offers a data point. According to the guide, on one long-horizon coding benchmark, Opus 5.5 cost 78% less per solved task than Opus 5, compared with 40% less on typical workloads. The guide used the comparison to support its claim that intelligence is becoming cheaper and that long-horizon tasks benefit the most, which it gave as one reason agents that run indefinitely have become more practical. In her comparison, she should record the 78% figure with its conditions: it comes from a single long-horizon coding benchmark and is measured per solved task.